The image dimension limit that applies to Claude Code depends on how many images are in context. For a single image, the API accepts up to 8000 pixels on the longest edge. When more than 20 images are in context, the limit drops to 3000 pixels. An image over these limits leads to errors such as `Image was too large`, so resize it before pasting.